**I'm new to the law-student plugin from claude-for-legal. If one of its skills gives me something that just seems off, I'm guessing I have to dig through my whole profile to work out the cause myself?**

According to the plugin, you shouldn't have to. The cold-start-interview skill, which runs setup for the law-student plugin in Anthropic's claude-for-legal repository, ends with a note on this point: "When a skill's output feels off, that's usually a position to tune. The output will tell you which one." The position is an entry in your practice profile, the configuration file written from your setup answers. The note says "usually," so a profile setting is the likely cause and not a guaranteed one. Its claim is that the skill's output itself identifies which position to adjust.